Monday mornings at a neighborhood bakery begin with the owner opening several screens to work out how the weekend went. He also keeps forgetting to chase late-paying cafés and to reorder flour.

Scheduled tasks in Claude for small business, Anthropic's workflow offering for owners, address both problems. Tasks such as follow-ups, overdue invoices and reorders are set up once and then run on the owner's schedule, with Claude keeping track so that he does not have to remember them.

One workflow handles the start of the week. It delivers a brief in Slack at 6:30 every Monday without being asked. The brief highlights four things: his cash, weekend sales, the week ahead, and the one thing that needs his attention that day. He turns it on by installing the Small Business plugin and picking the workflows that Claude should handle.